**Calling Validate External Key with curl**

Validate External Key, the Claude API endpoint that checks an external key config against the customer's KMS (key management service), is called with a POST that has no body. The request goes to `api.anthropic.com`, sends `Content-Length: 0`, and passes the Anthropic API key as a bearer token. `$EXTERNAL_KEY_ID` holds the ID of the External Key.

```bash
curl https://api.anthropic.com/v1/organizations/external_keys/$EXTERNAL_KEY_ID/validate \
    -X POST \
    -H 'Content-Length: 0' \
    -H 'anthropic-version: 2026-10-21' \
    -H "Authorization: Bearer $ANTHROPIC_API_KEY"
```